**Q: A colleague mentioned that Claude Enterprise can now pick the model for you. What is that feature, and when did it come out?**

That is the model router, which Anthropic introduced in beta for Claude Enterprise on December 14, 2026. It works in the unified Claude experience, which brings chat and Cowork together, and it shows up in the model picker under the name "Auto." After an admin turns it on, Auto becomes the default in the picker for members who have access to it. Claude then chooses among Claude Haiku 5.5, Sonnet 5.5 and Opus 5.5 for each new chat.